**What are the Claude button's default dimensions? I'm adding it to our design mockups.**

These figures apply to the Claude Platform OAuth (beta) sign-in and Linked billing buttons at the default 14-pixel font size, on a page with a root font size of 16 pixels.

The button stands 40 pixels tall. Padding is 8 pixels at the top and bottom and 12 pixels on the left and right. Corners have an 8-pixel radius, and the border is 1 pixel wide. The logo measures 20 by 20 pixels, with 10 pixels separating it from the words. The label is set at weight 500 in the system's sans-serif font.

If your mockup uses another font size, scale these numbers together, apart from the border and the focus outline, which stay fixed.